The stakeholder-update skill in Anthropic's Product Management plugin tells Claude to draw context from whichever tools are connected. A project tracker supplies the status of roadmap items and milestones, items completed since the last update, at-risk or blocked items, and sprint or iteration progress. Chat supplies team discussions, blockers raised in channels and decisions made asynchronously. Meeting transcription supplies recent notes, decisions and action items. A knowledge base supplies meeting notes, decision documents and design reviews.